`sandbox.idleTimeout` is the setting in the `cma-sandboxes` Helm chart that controls the idle limit of the self-hosted Claude Managed Agents workers (beta) that the chart starts. The idle limit is how long a session can stay idle before the worker finishes with it, and the chart uses 30 minutes. That differs from the workers' own default of 60 seconds, which you change with `--max-idle` on the `ant` CLI worker or with `max_idle` (TypeScript: `maxIdleMs`; Go: `MaxIdle`) on `EnvironmentWorker`.